Data about employees, events, jobs and the account can be retrieved from Workable through an AI assistant using seven listed tools. Employee data comes through `get_employees` and `get_employee`, event data through `get_events` and `get_event`, and job data through `get_jobs` and `get_job`. For the account's custom attributes, the tool is `get_account_custom_attributes`. Each belongs to the Workable MCP server, according to the Workable plugin's listing on the Claude marketplace.